Sessions that stay queued while you set up the self-hosted Agent Proxy for Claude Code are a reason to read the runner's log. One pattern there is a case for your Anthropic account team, so get in touch with them, and leave the proxy and its rules as they are while the error is being fixed. The pattern is a `[runner:error]` line telling you to remove `--agent-proxy-url`.